Network engineer Yuki needs to confirm where a warehouse app's Claude calls are actually going. She finds the host on some trace records but not on others, and suspects a collector bug.

OpenTelemetry spans for Claude API requests describe the URL with these attributes:

- `server.address`: the host, for example `api.anthropic.com`
- `server.port`: the URL's port, or the scheme's default port if the URL has none
- `url.scheme`: for example `https`
- `url.path`: for example `/v1/messages`
- `url.query`: only the query parameters that the endpoint defines, and absent when there are none
- `url.full`: the request's URL

The gap she sees can be expected behavior. API spans, the ones the Claude API emits, don't have `server.address`, `server.port`, or `url.full` for requests sent through a cloud platform such as Claude Platform on AWS. That exception names API spans, so Yuki can check the Anthropic SDK's span for the request instead.